One in-process MCP server may need a different time limit for its tool calls than `MCP_TOOL_TIMEOUT` gives. From TypeScript Agent SDK v0.3.248 on, that server can carry its own limit in milliseconds, which Claude Code uses for it instead. A value such as `500` or `1500.5` is ignored, because only whole numbers of 1000 or more count. The limit is the `timeout` option of `createSdkMcpServer()`.

```typescript
createSdkMcpServer({ name: "notes", timeout: 5000 });
```